A CI pipeline can skip the browser step entirely when it uses QuickDesign's command-line tool, provided it has a Supabase JWT (JSON Web Token) to hand over. If the token sits in a file, it can be piped in with `cat my-token.txt | quickdesign login --token-stdin`. It can instead be given as an argument, as in `quickdesign login --token <supabase-jwt>`. The third option sets a variable ahead of the command itself, for example `QUICKDESIGN_TOKEN=<supabase-jwt> quickdesign spy brands`. A `--timeout <ms>` flag is accepted by `login` as well. All of these belong to the QuickDesign CLI, distributed as `@quickdesign/cli`.